**Anthropic PHP SDK 0.48.0: Managed Agents and web_fetch additions**

Version 0.48.0 of the Anthropic PHP SDK, dated 2026-09-10, added auto mode tool permissions for Managed Agents. It also supported mounting public GitHub repositories in Managed Agents sessions without an `authorization_token`, a change that covered public repositories only. For the web_fetch tool, the release added the error code `content_too_large`.